**`emojiCompletionEnabled` setting in Claude Code**

`emojiCompletionEnabled` controls emoji shortcodes in the Claude Code prompt input, the feature that turns typed names like `:heart:` into ❤️. Setting it to `false` in `settings.json` turns the feature off:

```json
{
  "emojiCompletionEnabled": false
}
```

Both halves of the feature stop. The suggestion popup that opens after `:` and at least two characters, such as `:hea`, no longer appears, and a complete shortcode is no longer replaced inline when you type its closing colon.